# Code review: classifying Compliance API failures in Python

This helper, written in plain Python without an SDK, sorts failed responses from the Claude Compliance API:

```python
def classify(status, body):
    if status in (401, 403):
        return "bad_key"
    if status == 404:
        return "resource_gone"
    return "other"
```

**Comment 1: 401 and 403 need different handling.** A 401 with type `authentication_error` means a Compliance Access Key (`sk-ant-api01-...`) or Admin API key (`sk-ant-admin01-...`) failed to authenticate. With `API key is invalid.`, for instance, the sent value matches no usable key, perhaps because it was truncated or altered in storage. The operator compares it with the secret saved at creation and makes a new key if the saved copy is wrong, as the full secret appears only once. A valid key with the wrong scopes gets 403.

**Comment 2: a 404 does not prove deletion.** Requests with no key, or a key of another type, receive a 404 "Request not authenticated" error on all endpoints except organization settings and Security posture. An unset credential could make this code drop live resources.

**Comment 3: some 403s are unrelated to scope.** For a project in the new projects experience, project and file deletes can be refused by organization settings. That 403 usually carries an error code, found in `error.details.error_code`.

```python
def classify(status, body):
    error = body["error"]
    code = (error.get("details") or {}).get("error_code")
    if status == 401 and error["type"] == "authentication_error":
        return "not_authenticated"
    if status == 403:
        return "inspect_error_code" if code else "inspect_message"
    if status == 404:
        return "verify_key_before_dropping"
    return "other"
```